**Limiting how much effort users can pick for one model**

Higher effort levels take longer and use more tokens, so an administrator of Claude Desktop on third-party (3P) may want a ceiling per model. With a ceiling in place, the **Effort** control in the Claude and Code tabs stops offering anything above it. The ceiling can be `low`, `medium`, `high`, `xhigh` (which users see as **Extra**) or `max`. Type it exactly, because an unrecognized value leaves the model capped at low. The field that holds this ceiling is `maxEffort`, written on the model's entry in the `inferenceModels` list.